To make an update depend on a memory still having a known hash, a Terraform configuration supplies the expected SHA-256 as 64 lowercase hexadecimal characters. An earlier read or list call usually provides it, and hashing the UTF-8 content locally works too, since the server applies no content normalization. On the Anthropic provider's `anthropic_beta_memory` resource, this string is the optional `content_sha256` field of the nested `content_sha256` block, which `precondition` requires.